An indie record label connects its release-planning agent to Linear and Slack. The developer has drafted two helpers: a lookup table that says which stored login belongs to which service, and a background job that renews the logins.

Claude Managed Agents covers both. Third-party services such as these are reached through MCP servers declared in the agent config, and each server has a credential stored in a vault with `vaults.credentials.create()`. The platform matches an MCP credential to its server by the server's URL, which makes the lookup table redundant. What the developer does have to get right is the URL: the Linear credential should point at the same URL as the Linear MCP server that the agent declares, and likewise for Slack.

MCP credentials also auto-refresh, so the renewal job can be dropped too.